An engineering manager at a furniture maker with offices in several countries wants to add AI features to an internal catalog tool. His team is small, so he would like Amazon's cloud to run the models, and he wants one set of rules across all the offices.

Anthropic offers Claude on Amazon Bedrock for this kind of setup. It is one of two Claude API options on AWS, the other being Claude Platform on AWS. On Bedrock, Claude models are fully managed by AWS. Anthropic says customers can build there with unified governance, meaning they apply their own policies, logging, and access controls, and with international data locality, since inputs, outputs, and inference run inside an AWS security boundary the customer controls. His developers would call Claude through the Bedrock SDK.